**Briefing: symptoms and error patterns in Claude for Office deployments**

Anthropic's anthropics/financial-services repository contains the claude-for-msft-365-install plugin, whose `debug` command (`commands/debug.md`) directs Claude to help an enterprise admin with add-in deployment trouble. Claude's opening move is to ask for the symptom, which decides the route.

| What the admin reports | Where Claude goes |
|---|---|
| Manifest updated, users see old config | Stale config after update |
| "Connection failed" | Reading the error paste |
| Add-in missing from Excel/PowerPoint | Add-in not visible |
| Wants to test a manifest locally first | Sideloading for local debugging |
| Sign-in popup fails or loops | Admin consent |
| Needs the browser console | Opening browser devtools |

For old config, an early check is the version listed under M365 Admin Center → Integrated apps → the add-in. Admin Center discards, without any message, a manifest re-uploaded with an unchanged `<Version>`, so the fourth segment has to be bumped for a fix to take.

For connection failures, the add-in's error paste ends with a `Raw error:` block holding the SDK or HTTP error. The debug command calls it the ground truth and lists four common patterns.

| Raw error | Meaning |
|---|---|
| `invalid_client` (401, Google) | The `google_client_secret` is wrong for that `google_client_id`; verify in GCP Console → Credentials |
| `Load failed (<host>)` | The network is blocked at the WebView layer; the firewall needs to allow that host |
| `STS AssumeRoleWithWebIdentity failed` | The AWS IAM OIDC provider is misconfigured, or the role trust policy is wrong |
| `HTTP 401/403` (gateway) | The token is bad, or the gateway rejected the key |